After a member signs in with their Claude account, the Claude for Microsoft 365 add-in fetches the organization's console settings from `api.anthropic.com`. Three controls can be in the way: a network that doesn't allow that domain, an IP allowlist missing the member's address, or tenant restrictions (a list of allowed organizations) missing the organization's ID. The last two matter only to organizations that use them. An admin checks these when "Try again" doesn't clear the add-in message "Couldn't load your organization's settings".